A retailer is opening three stores before the holidays, and Gabriela, its recruiting operations lead, has many positions and new recruiter accounts to set up in Greenhouse. Entering them one by one would take days.

The official Greenhouse MCP server, which connects Claude to a Greenhouse recruiting workspace, includes bulk creation tools. Its Claude marketplace listing names these:

```
bulk_create_candidates
bulk_create_jobs
bulk_create_openings
bulk_create_users
bulk_create_custom_field_options
bulk_create_blocked_spam_sources
```

For Gabriela, `bulk_create_jobs` and `bulk_create_openings` match the positions, and `bulk_create_users` matches the accounts. The remaining tools create candidates, custom field options and blocked spam sources in bulk. She asks Claude for the work in plain language, since that is how the connector is used.